`claude_chat_created` is the `type` value that marks a chat-creation event in the Compliance API Activity Feed. The event identifies its chat with `claude_chat_id`, whose value starts with `claude_chat_`. This example event also has its own `activity_...` ID, a timestamp, two organization identifiers, a project ID, and a `user_actor` describing the user.

```json
{
  "id": "activity_01DeFgHjKmNpQrStUvWxYzAb",
  "created_at": "2026-04-10T08:09:10Z",
  "organization_id": "org_01Wv6QeBcDfGhJkLmNpQrSt8",
  "organization_uuid": "abcdef01-2345-6789-abcd-ef0123456789",
  "actor": {
    "type": "user_actor",
    "email_address": "user@example.com",
    "user_id": "user_01TuVwXyZaBcDeFgH2JkLmN4",
    "ip_address": "192.0.2.34",
    "user_agent": "Mozilla/5.0..."
  },
  "type": "claude_chat_created",
  "claude_chat_id": "claude_chat_01CdEfGhJkMnPqRsTuVwXyZa",
  "claude_project_id": "claude_proj_01KGp4eZNug9ri4kE35RSppq"
}
```